**Eval-Driven Agent Development workshop: command to make the agent produce a deck?**

Use the `create-slides` npm script, passing either a task name or `--all`:

```bash
npm run create-slides -- technology
npm run create-slides -- --all
```

The first line runs the slide-generating agent on a single task, here `technology`. The second runs it on all the tasks. The code for this step in Anthropic's workshop is `src/create-slides.ts`, which starts a Claude Managed Agents session and downloads the pptx file (the slide deck) that the agent produces. It is also the file where you paste `ENVIRONMENT_ID`, `AGENT_ID` and `WORKSPACE_ID` after creating the environment and the agent.